A trial balance, an income statement, a balance sheet, and VAT and corporate tax returns are among the reports Claude can read for a signed-in user, together with underlying records: bank transactions, journals, ledger entries, the chart of accounts, customers, suppliers, and their invoices and payments. Company context, fiscal years and a change log spanning 4 weeks complete the set. All of it comes through the Pennylane connector, which links Claude read-only to the Pennylane accounting platform, within what that user already sees there.